`betas: [...]` is the array argument that `client.beta.messages.stream` takes in the Anthropic Ruby SDK when a streamed Claude API request uses beta features. The stream it returns has the same helpers as one from the non-beta `client.messages.stream`, among them `text` and `accumulated_message`. Their ordering rule carries over too: `text` goes first, because it yields nothing after the stream is consumed. In this example, `betas` is an array defined earlier.

```ruby
stream = client.beta.messages.stream(
  model: :"claude-opus-5-6",
  max_tokens: 64000,
  messages: [{ role: "user", content: "Write a limerick" }],
  betas: betas
)
stream.text.each { |text| print(text) }
message = stream.accumulated_message
```